# Design note: how Claude Code keeps the local settings file personal

`.claude/settings.local.json` holds one person's Claude Code settings for one project. Claude Code writes to it as well as reading it: choosing "Yes, and don't ask again" on a Bash permission prompt stores that approval there as an `allow` rule. Two behaviors keep the file personal.

## Staying out of commits

On its first write to the file in a git repository that doesn't already ignore it, Claude Code adds this pattern to your global git excludes file:

```
**/.claude/settings.local.json
```

Because the excludes file is global, the one entry keeps the local file out of your commits in every repository. Its location follows your git setup:

| Condition | Excludes file |
| :- | :- |
| Global git config sets `core.excludesFile` to an absolute or `~`-prefixed path | That path |
| Otherwise, with `XDG_CONFIG_HOME` set | `$XDG_CONFIG_HOME/git/ignore` |
| Otherwise, with `XDG_CONFIG_HOME` unset | `~/.config/git/ignore` |

The trigger is a write by Claude Code. If you made the file by hand and Claude Code hasn't written to it yet, you need to add it to `.gitignore` yourself.

## Skipping the trust step

Claude Code requires workspace trust, the step in which you trust a folder, for the committed `.claude/settings.json`. The local file is treated differently because it is yours and not the repository's, so its `allow` rules apply without that step. The exemption depends on the file being untracked. A local file that git tracks is subject to workspace trust too, which makes the ignore entry matter for permissions as well as for clean commits.